An IT administrator switched on Salesforce access for Claude on Monday. By Tuesday, one sales rep says Claude still can't see her accounts, and a manager assumes Claude can now read every record in the company.

Both reactions are explained by how Claude connectors work. A connector gives Claude access to a tool a team uses, such as Salesforce, Slack or Google Drive, and access passes through three gates:

1. An admin enables the connector org-wide.
2. The user's role includes the connector.
3. Each user links their own account, unless the organization has set up managed authorization through its identity provider.

The administrator has opened the first gate, so he should check the rep's role and whether she has linked her account. The manager is mistaken: enabling a connector does not give Claude everyone's data. Claude can only access data within that user's existing permissions.